**Q: My virtual mic works in the Zoom Video SDK on Windows, but the sound keeps stuttering. What's going on, and how do I smooth it out?**

According to the Zoom plugin's "Send Raw Audio" example (anthropics/knowledge-work-plugins), choppy audio comes from inconsistent send timing. The fix is to send each chunk of audio on a precise 20 ms interval. Record `startTime` with `std::chrono::steady_clock::now()` at the top of each loop pass, send the chunk, measure how long that took, and sleep for the remainder:

```cpp
auto chunkInterval = std::chrono::milliseconds(20);
// ... send chunk ...
auto elapsed = std::chrono::steady_clock::now() - startTime;
std::this_thread::sleep_for(chunkInterval - elapsed);
```

The example's full send loop also checks that the remaining time is positive before it sleeps.